**Q: I teach middle school and I'm trying to picture how this works. If I use the Brisk Teaching connector in Claude to make a quiz, I assume whatever it produces is final, and I either hand it out as is or start over. Have I got that right?**

No, the material can be changed. According to the Brisk Teaching listing in the Claude marketplace, you describe what you need, Brisk builds it in your account with easy-to-share links, and you can then edit and refine it before bringing it to your students whenever you're ready. Quizzes are one of the things the listing names, together with interactive student activities, standards-aligned lessons "and more." The listing also claims that ideas become classroom-ready materials "in seconds."